During a code review at a weather-data company, Lena notices that a teammate's pull request wires up tools with `server.tool()` in one file and `server.setRequestHandler(ListToolsRequestSchema, ...)` in another. She suspects these calls are out of date and wants to know what to ask for instead.

The Node/TypeScript guide in Anthropic's mcp-builder skill, written for v1 of the MCP TypeScript SDK, marks this point as important. It says to use `server.registerTool()`, `server.registerResource()` and `server.registerPrompt()`. It says not to use old deprecated APIs such as `server.tool()`, `server.setRequestHandler(ListToolsRequestSchema, ...)` or manual handler registration. The guide's reason is that the `register*` methods provide better type safety and automatic schema handling, and it calls them the recommended approach. Lena can ask her teammate to move both files to `server.registerTool()`. The advice applies to projects already on v1 of `@modelcontextprotocol/sdk`.